**Limits of `mcp-client-2025-11-20`**

`mcp-client-2025-11-20` enables a version of the MCP connector, the beta Messages API feature for calling tools on remote Model Context Protocol (MCP) servers, that lacks two capabilities. It cannot pin a tool list, meaning fix the set of tools that Claude receives from a server during a conversation, and it does not return images from MCP tools. Pinned tool lists need one of the two later headers: `mcp-client-2026-09-15` or `mcp-client-2026-11-21`.